**Selecting Managed Agents sessions by creation time**

Choosing sessions by when they were created means deciding whether the boundary instant counts. On `GET /v1/sessions`, the Claude API's beta List Sessions endpoint for Managed Agents, a lower bound that includes the instant is `created_at[gte]`, and one that leaves it out is `created_at[gt]`. For an upper bound, `created_at[lte]` keeps a session created exactly at that time, while `created_at[lt]` drops it. All four take a string in date-time format.

```
GET /v1/sessions?created_at[lt]=2026-03-15T10:00:00Z
```